**Which PgBouncer version works in transaction mode on both sides of the 0.20.0 upgrade?**

*I want to stay in transaction mode the whole way through our self-hosted Claude Managed Agents upgrade to 0.20.0. Just tell me the PgBouncer version to pin.*

No version is safe for both releases in that mode. With a PgBouncer older than 1.26, agents' sessions on 0.20.0 can end permanently. With 1.26 or later, the old release can stall. Azure's built-in PgBouncer is subject to the same constraint.

Leave transaction mode before you upgrade, either by connecting directly to the database or by putting PgBouncer in session mode. Once you're sure that you'll keep 0.20.0, you can return to transaction mode on PgBouncer 1.26 or later.